A developer building a research assistant on the Claude API platform notices that one agent session no longer has an input she attached earlier. Her own logs capture only the calls her service makes, so she can't tell whether it was removed or changed elsewhere.

The Claude Compliance API activity feed logs these events. With `GET /v1/compliance/activities` and the `activity_types[]` filter, she can ask for the three types covering resources attached to a session: `platform_agent_session_resource_added`, `platform_agent_session_resource_updated` and `platform_agent_session_resource_deleted`.

```http
GET /v1/compliance/activities?activity_types[]=platform_agent_session_resource_deleted
```

The session's own lifecycle uses `platform_agent_session_created`, `platform_agent_session_updated`, `platform_agent_session_archived` and `platform_agent_session_deleted`. When a single thread within a session is archived, the feed records `platform_agent_session_thread_archived` instead.